# Migration checklist: from experimental MCP tasks to the Tasks extension

This checklist is for Model Context Protocol (MCP) implementers who built on the experimental `tasks` feature of the `2025-11-25` specification. It follows SEP-2663, the proposal created on 2026-04-27. That proposal is Final and is not updated for later protocol changes, so verify each step against the current MCP specification and its changelog.

1. **Treat tasks as an extension.** The `2025-11-25` version was a stopgap until an extension mechanism existed. SEP-2663 removes it from the core protocol and defines tasks as an official extension, identified as `io.modelcontextprotocol/tasks`.
2. **Implement the three methods.** They are `tasks/get`, `tasks/update`, and `tasks/cancel`.
3. **Delete calls to `tasks/result`.** The blocking method is removed. Polling now runs through `tasks/get` together with the new `tasks/update`.
4. **Stop flagging individual requests.** Servers can return a task in response to an ordinary request that has no `task` flag. The per-request opt-in and the preliminary `tools/list` call are both eliminated, and the extension capability is the only handshake point.
5. **Remove client-hosted tasks.** SEP-1686 let a client host tasks for elicitation and sampling, partly to avoid coupling tasks to tool calls. A server would have to poll the client for such a task, and each of those polling requests is unsolicited by definition. SEP-2260 makes any unsolicited server-to-client request invalid, so SEP-2663 drops client-hosted elicitation and sampling tasks.